# Comparing the three latency optimization data files in Claude Cookbooks

The anthropics/claude-cookbooks repository on GitHub keeps the data behind its latency optimization notebook in the folder `latency_optimization/results`. Three files live there, and in each of them one line stands for one task attempt.

| | sweep.jsonl | baseline.jsonl | race.jsonl |
|---|---|---|---|
| Prompt caching | on | off | on |
| Attempts run | 15,246 | 462 | 16,632 |
| Attempts that count | 15,172 | 462 | 16,632 |
| Rounds | 3 | 3 | 3 |
| Settings | 33 | 1 | 36 |

**sweep.jsonl** is about 8.4 MB. Its `caching` field says "on" on every line, and it is the only one of the three in which fewer attempts count than were run.

**baseline.jsonl** is the uncached file. None of the requests behind it carried `cache_control`, which is why its `caching` field reads "off". It covers a single setting, and no attempt was left out.

**race.jsonl** holds the final run, the one behind the notebook section titled "Putting it all together". It covers 9 shortlisted model settings: Haiku 5.5 at every effort, Sonnet 5.5 at every effort, and Opus 5.5 with fast mode at every effort. Each of the nine ran with two further options, prefetch and bigger pages, switched on or off. Prompt caching was on throughout, and the cache for each setting was written before that setting's tasks began, so none of the counted attempts met a cold cache.